# Troubleshooting Claude Code: missing features and gateway rejections

Several Claude Code features can be turned off by an environment variable set to `1`, either in your shell or under the `env` key of a `settings.json` file. When a feature is missing, check the matching variable.

**`/loop` is gone and scheduled tasks stopped firing.** Look for `CLAUDE_CODE_DISABLE_CRON`. It disables session-scoped scheduled tasks, so the `/loop` skill and `CronCreate` are unavailable. Tasks scheduled earlier stop firing too, even ones already running mid-session.

**`/rewind` cannot restore code changes.** `CLAUDE_CODE_DISABLE_FILE_CHECKPOINTING` turns off file checkpointing, which that restore depends on. Changing the `fileCheckpointingEnabled` setting will not help, because the variable overrides it.

**Fast mode is off.** Check `CLAUDE_CODE_DISABLE_FAST_MODE`, which disables fast mode.

**Remote Control is unavailable.** On v2.1.319 or later, `CLAUDE_CODE_DISABLE_FEATURE_FLAGS` stops feature-flag fetching. Remote Control and the other features that need flag fetching go away with it. Telemetry event logging remains on unless `DISABLE_TELEMETRY` is set as well.

To see a shell value on macOS, Linux or WSL, print it in the same shell:

```bash
echo $CLAUDE_CODE_DISABLE_CRON
```

If you remove a variable from a settings file, relaunch `claude`, since a running session keeps it set.

**A proxy gateway rejects requests.** Here the fix is to add a variable. The signs are an `Unexpected value(s)` error for the `anthropic-beta` header or an `Extra inputs are not permitted` error. Set `CLAUDE_CODE_DISABLE_EXPERIMENTAL_BETAS` to `1`. Claude Code then strips pre-release `anthropic-beta` headers, the body fields paired with them, and beta tool-schema fields such as `defer_loading` and `eager_input_streaming` from its API requests. MCP tool search is among the capabilities this removes.